**Haiku 4.5 for background requests behind a Claude apps gateway**

Haiku 4.5 became the model for Claude Code's background requests behind a Claude apps gateway in version 2.1.295 (October 8, 2026). Before that release, these requests used the session's model. The change has one exception: where the gateway does not serve Haiku 4.5, background requests fall back to the model that the session is using.